A synthetic biology founder knows his plan is risky and wants to learn which features would make that risk tolerable. The Risk Assessment and Assumption Analysis skill in Anthropic's Bio-Research plugin lists four green lights in Phase 4, Risk Profile Evaluation, which follows the completed table of scored assumptions. Early Go/No-Go means the highest-risk assumption is testable in under 6 months. Multiple Candidates means the project can succeed with several different outcomes. Graceful Degradation means that if assumption X fails, assumption Y provides an alternative path. Risk Distribution means high-risk assumptions are balanced across the timeline. If the founder can test his riskiest assumption in four months and has a second route available should it fail, his plan shows both Early Go/No-Go and Graceful Degradation.